**Recovering from an interrupted profile grant on Windows**

An incomplete profile read grant can be completed by the following `initialize()`, by installing again or by calling `grantWindowsProfileRead()`, or abandoned with `forgetWindowsProfileRead()`. A grant that never started, because sandbox sessions, commands or another profile operation were active, wrote nothing, so a previously made grant is still the current one. Either way the account and filters are already installed. Anthropic Sandbox Runtime (srt), in its alpha Windows install, signals the unattempted cases with `profile_grant_blocked_by_session` or `profile_operation_in_progress`, and a failure or timeout with `profile_grant_failed`.